Fatima coaches a youth football team and tracks her roster in a grid in Claude Docs. She was tabbing across cells and suddenly had an empty extra line at the bottom. Later she decided the whole grid should go.

Both cases have keyboard answers. In a Claude Docs table, Tab moves to the next cell, and pressing Tab in the last cell adds a row. That is useful when a new player joins, and when the row is unwanted, Cmd+Z (Ctrl+Z on Windows) removes it again.

For the table as a whole, Fatima puts the cursor in a cell with nothing selected and presses Cmd+F6 (Ctrl+F6 on Windows). Focus moves to the table's "More actions" button. Return (Enter on Windows) there opens a menu for commenting on, reacting to or deleting the table.